Anneke edits technical reports for an engineering consultancy, and she knows a familiar trap: fix paragraph five, break paragraph two, and the reviewer looks only at paragraph five because that was the earlier complaint. She worries that an agent revising its report across several rounds would slip through the same gap.

With Outcomes in Claude Managed Agents (beta), the checking agent, called the grader, is stateless. A fresh grader re-checks the whole artifact against the rubric on every iteration, so a criterion that passed in one round is examined again in the next. Anneke writes the rubric, meaning her definition of "done" and how to verify it, and sets a cap on the iterations. Each grading pass ends with a `span.outcome_evaluation_end` event, whose `result` gives the verdict (such as `satisfied`) and whose `explanation` holds the grader's feedback on the report as it now stands.